A senior analyst at a hotel group spends the last week of each quarter refreshing projections, explaining why numbers moved, and stitching together materials for the directors. Slides about AI do not persuade him; he wants to watch a tool handle documents like his.

The webinar "How finance teams use Claude Cowork", which Anthropic offers on demand, includes a hands-on demo of Claude Cowork working through what Anthropic calls "real finance artifacts". Four of them are named: rolling forecast updates, variance commentary, flux analysis and board-packet assembly. That list lines up with the analyst's quarter-end, from the updated projections and the explanations of changed figures to the packet that goes to the board. By watching the demo, he can compare Cowork's handling of each of the four artifacts with the way his own team prepares them.